**Q: Zoom Video SDK session, RTMS start event. Name, fields, and which ID do I sign with?**

Zoom sends `session.rtms_started` when the RTMS stream is ready for a Video SDK session. The payload has `account_id` and an `object` with `session_id`, `rtms_stream_id`, `server_urls` and `signature`.

Sign with `session_id`. The Zoom plugin in Anthropic's knowledge-work-plugins repository notes that Video SDK payloads use `session_id` instead of `meeting_uuid`, and that the HMAC signature must use `session_id` in the place where meeting code uses `meeting_uuid`.

```json
{
  "event": "session.rtms_started",
  "payload": {
    "account_id": "account_id",
    "object": {
      "session_id": "session_id",
      "rtms_stream_id": "stream_id",
      "server_urls": "wss://rtms-sjc1.zoom.us/...",
      "signature": "auth_signature"
    }
  }
}
```